**Q: We have a Ruby service nobody has updated since 2025. How can I tell whether its SDK version knew about Opus 4.1, Sonnet 4.5 or Opus 4.5?**

Compare your version with three 2025 releases of the Anthropic Ruby SDK. Version 1.4.0 (2025-08-05) added `claude-opus-4-1-20250805`. Version 1.10.0 (2025-09-29) added support for Claude Sonnet 4.5 along with context management features. Version 1.16.0 (2025-11-24) added support for Claude Opus 4.5, together with Effort, advanced tool use features, Autocompaction and Computer Use v5. For example, a service on 1.12.0 includes the Claude Opus 4.1 and Claude Sonnet 4.5 additions, but it predates Claude Opus 4.5, Effort and Autocompaction, which all arrived in 1.16.0.